Everyone in Lucia's architecture practice formats project handover notes differently. She wants Claude to do it her way each time and wants colleagues to get the same result, and the firm's one developer asks whether he can build something of his own.

Anthropic's Claude product overview gives three routes for customizing Claude. With skills, a user teaches Claude new skills, records them and shares them with the team, and Claude repeats a saved skill the user's way. That fits Lucia's handover notes. With plugins, users add extensions from the marketplace that extend what Claude can do. With custom plugins and MCPs, users build their own, including local desktop extensions, which is the route open to the developer.